**`model_tier_defaults.md` in the math-olympiad skill**

`model_tier_defaults.md` is a reference file of math-olympiad, a Claude Code plugin for competition math with adversarial verification, published in the anthropics/claude-plugins-official repository. It sets the skill's parameters separately for three model tiers: Haiku, Sonnet and Opus. According to the file, budget is not what limits these settings. It names two constraints instead. One is diminishing returns: adding voting verifiers stops helping past a point. The other is the asymmetric noise floor: the file regards Haiku verifiers as individually less reliable, so it answers with width rather than depth.